The lead developer of a recipe and meal planning app is asked by a colleague whether switching on Anthropic's audit records will lock reviewers out of the app's prompts. Another teammate fears the reverse, that enrolling gives Anthropic staff new permission to read them.

Neither happens. Access Transparency on Claude Platform writes an `anthropic_access` event to the Compliance API Activity Feed when Anthropic personnel view covered content. It is a record of access, and it neither grants nor restricts that access.

The purposes for which Anthropic personnel may access the content are governed by the company's agreement with Anthropic and by the Usage Policies at https://www.anthropic.com/legal/aup. Those purposes stay the same with Access Transparency enabled or not. To answer what is permitted, the developer points colleagues to those two documents; to answer what was viewed, he points them to the feed.